To put a ceiling over everything one Claude Platform workspace spends, after any per-session controls, an administrator wants a last safeguard that limits losses even though it saves nothing per task. The workspace spend limit fills that role. Administrators who rely on the Default Workspace need a second look, since certain usage there, such as Managed Agents sessions, may escape the workspace limit. For that usage, the organization's spend limit is the one that applies.